**`--lock-to-account <email>`**

`--lock-to-account <email>` is an option passed when starting a runner for a Claude Code self-hosted environment, a feature in public beta on Team and Enterprise plans. For a test runner on a CI host, set it to the email address that `claude -p` is signed in with. The lock keeps other people's sessions away from that host's Claude sign-ins.